`output_config.effort` in the Claude API takes one of five levels: `low`, `medium`, `high`, `xhigh` or `max`. The level used when a request sets none is model-specific. Claude Opus 5 falls back to `high`, whereas Claude Opus 5.6, Claude Sonnet 5.6 and Claude Opus 5.5 fall back to `medium`. This Python SDK request names a level explicitly:

```python
response = client.messages.create(
    model="claude-opus-5-6",
    max_tokens=16000,
    output_config={"effort": "xhigh"},
    messages=[{"role": "user", "content": "Review this proof"}]
)
```